`data_refreshed_at: null` alongside empty `data` tells you that Claude Platform's Usage and Cost Analytics API (beta) has received no data yet for any part of the range. It is not evidence of zero spend. Filters can empty a result as well, with no error raised: an unknown ID matches nothing, and neither does a misspelled `models[]` value. For Claude Enterprise organizations, filtering on `api_key_id`, `workspace_id` or `service_tier` likewise matches nothing.